# Briefing: Lloyd by The L Suite

Lloyd is a plugin made by The L Suite and listed in the Claude marketplace. Its subject is in-house counsel insights, and its tagline on the listing reads "Inhouse counsel insights for members of The L Suite." Access is restricted: Lloyd is for members of The L Suite only.

**What The L Suite says Lloyd connects to**

The L Suite describes Lloyd as a way to reach the collective knowledge of 5,000+ in-house counsel who make up The L Suite community. The company characterizes that knowledge as "cited & sourced."

**The material behind it**

According to The L Suite, five kinds of content are included in that body of knowledge:

1. Discussion threads, at 2,000+ annually.
2. Playbooks, numbering 300+.
3. Shared documents/artifacts, of which there are 3,000.
4. Video content, running to 2,000+ hours.
5. Outside counsel and vendor feedback, counted at 10,000 pieces and described by The L Suite as unbiased.

**Reading the figures**

All of these numbers, along with the descriptions "cited & sourced" and "unbiased," are The L Suite's own claims on its marketplace listing. The community size, threads, playbooks and video hours carry a plus sign, while the 3,000 documents and the 10,000 pieces of feedback are stated without one. Only the thread count is given as an annual figure.